**Q: My plan was to swap the model string in our `AnthropicBedrockMantle` code to Claude Mythos 5.2. Any catch?**

A big one: that client calls the `bedrock-mantle` endpoint, and Claude Mythos 5.2 isn't served there. Amazon Bedrock offers both Mythos 5.2 and Claude Fable 5.2 on `bedrock-runtime` only, the endpoint that hosts the `InvokeModel` and `Converse` APIs. A changed model string on `bedrock-mantle` won't reach either model.

The same check is worth making for any Claude model absent from the `bedrock-mantle` model list. Look at the models available on `bedrock-runtime`, or consult the AWS documentation page "Endpoint availability by models" (`https://docs.aws.amazon.com/bedrock/latest/userguide/models-endpoint-availability.html`), which shows the endpoint that serves each model.